**Why dated instructions do not belong in an Agent Skill**

An instruction such as "If you're doing this before August 2025, use the old API. After August 2025, use the new API" looks helpful while a migration is under way, yet it is going to turn wrong. For that reason, authors of Agent Skills on Claude Platform should keep out any content that will go out of date. The authoring guideline behind this is called "avoid time-sensitive information."